**Is `type` required on toolset `configs` entries in Managed Agents, or is `name` enough?**

`name` is enough. Claude Managed Agents (beta) infers an entry's `type` from its `name` on the server, so you can omit it from requests. Responses always include it. When you do send `type`, it takes the same value as `name`. Entries that set only `name`, `enabled` and `permission_policy` are valid either way, like this one:

```json
{
  "type": "agent_toolset_20260401",
  "configs": [
    { "name": "web_search", "enabled": false }
  ]
}
```

The SDKs model each entry as a union discriminated by `type`, but that typing does not change the JSON an entry serializes to. In C# and Go the fields are `Type`, `Name` and `Configs`.